**I saved a workbook with openpyxl, opened it in pandas, and all my formula cells came back empty. What's going on?**

openpyxl writes formulas as strings and stores no cached values, which are the saved results that readers display without computing anything. Until the file is recalculated, every formula cell reads back as `None` to anything that relies on cached values: `pandas`, `load_workbook(data_only=True)` and most previewers. Anthropic's xlsx skill for Claude, in the anthropics/skills repository, explains this and makes recalculation mandatory whenever a file contains formulas. The skill supplies a script for it, run from the skill's directory:

```bash
python scripts/recalc.py output.xlsx
```